What happens if you attach a Model Context Protocol (MCP) server to an agent before its host is allowed? In self-hosted Claude Managed Agents, the save is rejected. Since the allowlist starts empty and a listed hostname doesn't cover subdomains, a new or slightly different host triggers this. The response is a `400` error reading `MCP server URL host "{host}" is not allowed`.